# Decision guide: can the Admin API tag this project?

A project tag pairs a tag key, such as `cost_code`, with a value, such as `CC-4410`, on a claude.ai project so that Claude Enterprise usage and cost can be totaled by that value. Work through these questions before you plan to set tags through the Admin API.

**1. Is your organization eligible?** The project tag API is a beta feature for eligible Claude Enterprise organizations. Look up the Claude Help Center article titled "Track spend by cost code with project tags" to learn whether yours qualifies. A Claude Console organization should break down cost by workspace with the Usage and Cost Analytics API instead.

**2. Does someone have to enable the feature?** No. If the organization is eligible, access is already in place. Setup work still remains, such as an organization owner creating a tag key in claude.ai, but the feature has no activation step.

**3. Does the project belong to your organization, and does it still exist?** A request that names another organization's project returns a `404` error. So does a request that names a deleted project.

**4. Is the project protected with trusted devices?** If it is, expect a `404` from the project tag endpoints, even though the project is still there.

When the first two questions are settled and neither of the last two rules the project out, try reading its tags. A project with no tags returns `tags` as `{}`. Further kinds of project can return `404` as well, so passing these questions does not guarantee that the request succeeds.